A panel titled "Compaction tokens" on a screenwriting tool's dashboard goes blank. The tool runs long Claude Managed Agents sessions, the other panels look normal, and nobody has touched the query, which reads the model name and token counts from the `anthropic.compaction` span.

The data moved. On December 16, 2026, API tracing, which exports OpenTelemetry spans for Claude API activity, began covering compactions in Managed Agents sessions. With that change, a compaction's model and token usage were placed on the spans for the compaction's model requests. Queries that read them from the compaction span needed updating.

The developer repairs the panel by pointing it at the model request spans belonging to each compaction and taking model and usage from there. Saved alerts and reports that read those values from `anthropic.compaction` need the same edit.